**Updating a plugin's surfaces, contact email, or data answer**

A developer with a plugin in the Claude directory may need to list it on different surfaces, switch to another contact email address, or revise the stated answer about whether the plugin collects or transmits user data. These three changes are made in the developer portal rather than in the plugin's files. Each is available from the plugin's **Settings** tab at claude.ai/directory/manage.